Which type should a struct field have once the type it named no longer exists? A developer of a wind-farm maintenance scheduler asks this while upgrading to Go SDK v2, which uses Claude API version `2026-10-21`. Her own record struct stored the kind of each Claude Managed Agents (beta) message under an SDK enum type that held a single member, and v2 has deleted that type.

Required fields that can carry only one value now use types from the SDK's `shared/constant` package. Any variable, field, or parameter of hers that used a removed enum type should be declared with the field's new type. For an agent message event, that type is `constant.AgentMessage`. When she needs the value itself, `constant.ValueOf[constant.AgentMessage]()` returns it.

```go
type LogEntry struct {
	Kind constant.AgentMessage
}

kind := constant.ValueOf[constant.AgentMessage]()
```